**Slow tool, or slow approval?**

An operations lead, Kwame, hears that the deployment agent "hangs on tools." The agent is built with the Claude Agent SDK and asks permission before certain actions. He cannot tell whether the commands are slow or whether the agent is mostly waiting for someone to approve them.

Agent SDK traces separate the two. Every tool invocation is wrapped in a `claude_code.tool` span, an OpenTelemetry record of a timed step, which has child spans for each phase:

- `claude_code.tool.blocked_on_user` covers the permission wait.
- `claude_code.tool.execution` covers the execution itself.

Comparing their durations in the tracing backend shows Kwame where the delay is. He turns tracing on with `CLAUDE_CODE_ENABLE_TELEMETRY=1`, `OTEL_TRACES_EXPORTER=otlp` and `CLAUDE_CODE_ENHANCED_TELEMETRY_BETA=1`, along with an OTLP endpoint. Since tracing is in beta, these span names may change between releases.